**Accept edits permission mode in Claude Code**

Accept edits is a Claude Code permission mode, one of the options that set what Claude can do without asking you. In this mode, Claude edits files without asking and also runs common filesystem commands like `mkdir` without asking. The mode does not approve everything: outside a cloud session, Claude still asks before other commands that aren't read-only.